An IT administrator at a touring theatre company keeps a record of how each tool used by staff handles sign-in. The tour manager wants to add a plugin that buys travel data for the crew's phones, and the administrator needs to fill in the authentication line for it.

The plugin is Saily, an eSIM store offering mobile data plans for travel across 190+ countries, listed in the Claude marketplace. AI agents reach it through the Saily MCP server, which lets them browse plans, compare prices and data allowances, and help users purchase eSIMs.

For authentication, Saily's listing states that the server supports OAuth 2.1 with PKCE. The administrator can record "OAuth 2.1 with PKCE" as the method. The same listing names the Machine Payment Protocol (MPP) too, but for a different purpose, which is direct REST-based purchases.